An 80-page engineering catalog packed with graphics and small print sits under both of Claude's page caps for PDFs (600, or 100 when the context window is under 1M tokens), yet the request can still fail. Dense material can fill the context window first, and a large file can fail early even when it was uploaded with the Files API. Sending the catalog in sections is the remedy to try, and downsampling its embedded images may help a large file. In Claude's PDF support, the page limit is therefore no guarantee of success.